For months a genealogy tool has run on Mythos Preview, sending about 1,200 tokens of fixed guidance on reading old parish handwriting with each request. Its developer tried to have that guidance reused between calls, saw no effect, and gave up.

The explanation lies in the minimum prefix length for Claude prompt caching. Mythos Preview needs 2048 tokens ahead of the `cache_control` marker, and anything shorter goes uncached without an error. Claude Fable 5, Claude Fable 5.1, Claude Fable 5.2, Claude Mythos 5, Claude Mythos 5.1 and Claude Mythos 5.2 all start caching at 512 tokens, though these values should be checked in the prompt caching docs before relying on them.

On any of those six models, the 1,200-token guidance qualifies with the usual marker:

```json
"system": [
  {"type": "text", "text": "<handwriting guidance>", "cache_control": {"type": "ephemeral"}}
]
```